**Vault `id`**

The `id` field of a `BetaManagedAgentsVault` object is a string that uniquely identifies a vault in the Claude API's Managed Agents beta. A vault stores credentials that agents use during sessions. Vault IDs start with the prefix `vlt_`, as in `vlt_011CZkZDLs7fYzm1hXNPeRjv`. The ID arrives in the response to Create a Vault (`POST /v1/vaults`) and is not one of that endpoint's body parameters.